# Worked Example: Auditing Filters Before Designing a New One

A designer wants to add an inline filter to a product's search results page. Before proposing it, she runs a pattern consistency audit in Claude Cowork, a check in which Claude finds existing surfaces that solve the same problem. Her working folder is `Design-system / Audits / inline-filter`, and it contains `component-inventory.md`, her reference list of components. She sends this prompt:

```
Before I propose a new inline-filter pattern for the search results page, find every surface in our product using something similar (chips, segmented controls, dropdown filters, faceted sidebars). For each, show a screenshot or Figma link, note which team owns it and how it performed (engagement or conversion if we have it). Tell me which pattern to reuse and why.
```

Four choices make this request effective.

**The variants are named.** Chips, segmented controls, dropdowns and facets are the same design intent under different names. Listing them widens Claude's search.

**The owner is requested.** She will need to talk to the owning teams either way, so the audit also serves as her stakeholder list.

**Performance is requested.** Asking how each surface performed changes the basis of the recommendation from taste to evidence, which she can bring to the design crit (the team's critique session). The phrase "if we have it" limits the request to the engagement or conversion data that exists.

**The reference list is in the folder.** Claude begins from her component list and then checks the live product for what has drifted from it.

The prompt ends by asking for a decision with a reason: which pattern to reuse, and why.